When a lesson is split into three leveled versions, the material they have in common should stay the same in each. One Claude for Teachers skill handles this by writing shared content a single time, which prevents drift between tiers. In one output turn it returns 3 tier documents ready for students (below, at and above grade level) plus 1 differentiation plan addressed to the teacher, each of them editable and printable. That skill is `k12-lesson-differentiation`, from Anthropic's anthropics/k12-teacher-skills repository.